**Deciding whether an HTTP-based MCP implementation needs the authorization flow**

A developer building a Model Context Protocol (MCP) client or server over HTTP is not required to add authorization, since version 2026-07-28 of the protocol marks the feature as OPTIONAL. Once the developer chooses to support it, a SHOULD-level rule applies: the HTTP-based implementation is expected to conform to the flow defined in the MCP authorization specification. Implementations on the STDIO transport or other transports get different guidance.